# Reaching inward by dialing out: a textbook passage on MCP tunnels

Some Model Context Protocol (MCP) servers run only inside a private network, yet they hold tools that Claude could use. MCP tunnels on Claude Platform, a research preview on the Claude API, solve this with a connection that starts on the private side.

The software that you deploy, the tunnel stack, has two parts from two vendors. Cloudflare's open-source connector, cloudflared, initiates outbound-only connections to the tunnel edge, and encrypted traffic from Anthropic arrives over them. Anthropic's proxy takes that traffic, terminates its inner TLS, validates that the upstream IP falls in an allowed range, and routes the request to the right MCP server. Both parts run in your network.

The word "inner" implies an outer layer, and the two have distinct endpoints and purposes. Outer mTLS (mutual TLS), paired with IP validation, sits between Anthropic and the transport provider and keeps unauthorized clients away from the tunnel. Inner TLS spans the longer distance from Anthropic's back end to your proxy, which prevents the transport provider or any network intermediary from inspecting payloads.

Once the stack is running, each exposed server has a hostname under the tunnel domain, and Claude can be given it in either of two ways. With Claude Managed Agents, the hostname is attached to an agent in the Claude Console. With the Messages API, it is passed through the MCP connector. The feature's beta header is `mcp-client-2026-11-21`.

Those two products mark the tunnel's reach. It connects a Claude Platform workspace to your servers, and it does not serve claude.ai. Using the same servers from claude.ai calls for a separate MCP tunnel in Claude Enterprise, whose network requirements and security model are its own.